Four tool names share the prefix `ZohoMCP_` on a Claude marketplace page: `ZohoMCP_listTools`, `ZohoMCP_getSchema`, `ZohoMCP_getFeatures` and `ZohoMCP_executeTool`. They are the tools listed for a connector that gives AI assistants a natural-language way to work with business data and analytics. That connector is the Zoho Analytics MCP connector, and its marketplace listing is titled Zoho Analytics Cloud.